**Q: Our team just got a new Spotify Confidence account and nothing is configured yet. I figured the Confidence plugin for Claude Code is only useful once setup is done elsewhere. Am I wrong?**

You are, because the plugin provides guided onboarding for new Confidence accounts. To begin, run this slash command in Claude Code and follow the setup wizard:

```
/confidence:onboard-confidence
```

According to the plugin's listing in the Claude plugin marketplace, onboarding includes user invitations, SDK client setup and data warehouse configuration. The listing names four data warehouses for that configuration: Snowflake, BigQuery, Databricks and Redshift.